A nightly job at a used-bookstore chain asks Claude to write shelf blurbs. The script glues a JSON body together as a string, posts it with `curl`, then pipes the reply through `jq` to pull out one field. A single missing brace broke it twice this month.

The Anthropic CLI, `ant`, replaces both halves of that pipeline. It offers every Claude API resource as a shell subcommand, and request bodies are built from typed flags or from YAML passed on stdin, so there is no JSON to write by hand. For the reply, the `--transform` flag takes a GJSON path, an expression that selects fields in a JSON document, and extracts the wanted field directly. The `jq` step drops out of the script.

For the bookstore, short values can go in flags, while a longer request reads more easily as a YAML file fed to the command's stdin.